To have an upload show up at `/data.csv` in a Claude Managed Agents session, describe it when the session is created. Three values are needed: the kind of resource, the ID of the file you uploaded, and the location, which has to be written as an absolute path.

```ts
const uploaded = await client.beta.files.upload({ file })
const resources = [{ type: 'file', file_id: uploaded.id, mount_path: '/data.csv' }]
```

These TypeScript fields are `type`, `file_id` and `mount_path`, and the array is passed as `resources` to `client.beta.sessions.create`.